**How do I undo the switch to adaptive thinking on Claude Opus 4.6, and does the timing matter?**

Timing does matter: make the change between turns. To return to extended thinking, the mode with a fixed thinking budget, set `thinking.type` to `"enabled"` again and put `budget_tokens` back. With the Claude API's Python SDK:

```python
import anthropic

client = anthropic.Anthropic()

response = client.messages.create(
    model="claude-opus-4-6",
    max_tokens=16000,
    thinking={"type": "enabled", "budget_tokens": 10000},
    messages=[{"role": "user", "content": "Plan a three-stop delivery route."}],
)
```

Expect the request that follows the rollback to miss the prompt cache. The same steps apply to Claude Sonnet 4.6. Extended thinking still works on both models but is deprecated there, and Claude 4.7 and later models offer no such rollback, because they reject `"enabled"`.